**I'm fairly new to Claude Code plugins. I was looking at Cortex AppSec from Palo Alto Networks and assumed it keeps all its data inside Claude Code. Have I got that right?**

No, the marketplace listing indicates otherwise. Under "What's included," the listing for the Cortex AppSec (Palo Alto Networks) plugin shows a component named Cortex Appsec, and that component carries the label "Sends data to another service." So at least this part of the plugin passes data out to a separate service.

The component's name is spelled slightly differently from the plugin's: it appears as "Cortex Appsec" with a lowercase "s," while the plugin itself is titled "Cortex AppSec (Palo Alto Networks)."